**Q: A colleague told me the Glean plugin for Claude has just one agent, a general search agent. Is that the whole list?**

No, the Glean plugin for Claude includes six agents, and the general search agent is only one of them. That one is `enterprise-searcher`, which looks across documents, Slack, email and other sources. The other five are `activity-analyzer` for user activity data, `codebase-navigator` for internal code repositories, `doc-reader` for enterprise documents, `meeting-analyzer` for meeting transcripts, and `people-finder` for locating people. These six agents come alongside the plugin's six skills and two hooks.